**How do I hide certain fields from the agent in a Zoom Cobrowse session?**

Configure privacy masking through the `piiMask` setting of the Zoom Cobrowse SDK. The zoom-cobrowse-sdk skill in the partner-built Zoom plugin gives this example:

```javascript
const settings = {
  piiMask: {
    maskType: "custom_input",           // Mask specific fields
    maskCssSelectors: ".pii-mask, #ssn", // CSS selectors
    maskHTMLAttributes: "data-sensitive=true" // HTML attributes
  }
};
```

Setting `maskType` to `"custom_input"` masks specific fields. You identify those fields with CSS selectors in `maskCssSelectors`, here the class `.pii-mask` and the id `#ssn`, and with HTML attributes in `maskHTMLAttributes`, here `data-sensitive=true`. Masking works on text nodes, form inputs and select elements, but images and links are not supported.